`AnthropicVertexClient` is the C# name for creating the SDK client for Claude Models on Google Cloud (Google managed), the counterpart of `AnthropicVertex`. Five more languages have their own names:

- Go: `vertex.WithGoogleAuth()`
- Java: `VertexBackend`
- PHP: `Anthropic\Vertex\Client`
- Ruby: `Anthropic::VertexClient`
- Rust: `vertex::Client`

To send user profile IDs, use the latest version, which puts the ID from its user profile argument into the `anthropic-user-profile-id` header.